A nonprofit program director opens her working folder and finds a subdirectory full of notes Claude can draw on. She would like to know what belongs in each part before she edits anything.

In the memory-management skill of Anthropic's productivity plugin, that subdirectory is `memory/`, the deep tier of a two-tier memory system. The skill lays it out beside the working-memory file like this:

```
CLAUDE.md          ← Hot cache (~30 people, common terms)
memory/
  glossary.md      ← Full decoder ring (everything)
  people/          ← Complete profiles
  projects/        ← Project details
  context/         ← Company, teams, tools
```

A grant acronym goes in `glossary.md`, which the skill calls the full "decoder ring." A board member's complete profile goes in `people/`, a program's details go in `projects/`, and notes on the organization, its teams and its tools go in `context/`.